Access Transparency reports human views of covered content by Anthropic personnel as `anthropic_access` events on the Compliance API Activity Feed. An empty feed means that no human at Anthropic has viewed the organization's covered content. It does not mean that the content went unprocessed by automated systems: Anthropic's safety systems and classifiers process content in normal operation without generating access events.